**Splitting a long simulation into shorter cells**

A simulation that needs several minutes won't fit in one REPL cell when Claude uses programmatic tool calling with the code execution tool (version `code_execution_20260120` or later, and not on Claude Haiku 4.5), since each cell gets 90 seconds of wall-clock time. That cap is in addition to the general maximum execution time, which applies to any tool call in the sandbox. A call that overruns the general maximum comes back from the Claude API with the error code `execution_time_exceeded`.